**`memory_versions.retrieve` in Claude Managed Agents (Python)**

`client.beta.memory_stores.memory_versions.retrieve()` fetches one memory version, which is an immutable snapshot (`memver_...`) created when a memory in a Claude Managed Agents memory store changes. The response carries the same fields as an entry in the version list, and it adds the full `content` body. The call takes the version's ID and the ID of the store that owns it. Memory stores are in beta.

```python
version = client.beta.memory_stores.memory_versions.retrieve(
    version_id,
    memory_store_id=store.id,
)
print(version.content)
```